**Q: What's the syntax for cutting a segment versus generating vertical videos with VideoDB's slash commands?**

The VideoDB plugin for Claude has a command for each. `/clip` cuts a clip or highlight reel from a video, taking either a time range or a highlights phrase:

```
/videodb:clip <YouTube link, URL or m- id> <mm:ss-mm:ss | "highlights of ...">
```

`/shorts` picks the best moments of a long video for vertical Shorts, Reels or TikToks:

```
/videodb:shorts <YouTube link, URL or m- id> [how many, how long, what kind of moments]
```

Both start with the video, given as a YouTube link, a URL or an `m-` id. After that, `/clip` takes what to cut, while `/shorts` takes how many, how long and what kind of moments.